When a Zoom Meeting SDK for Linux bot hangs indefinitely on join and none of its callbacks fire, the Zoom plugin's `meeting-sdk/linux` skill points to a missing event loop. The SDK delivers callbacks only through GLib, so the program has to include `<glib.h>`, build a loop and keep it running. Recurring work can be scheduled beforehand with `g_timeout_add_seconds`. The loop is created by `g_main_loop_new(NULL, FALSE)`, and the call that runs it, blocking until quit, is `g_main_loop_run(loop)`.

```cpp
#include <glib.h>

GMainLoop* loop = g_main_loop_new(NULL, FALSE);
g_timeout_add_seconds(10, check_meeting_status, NULL);
g_main_loop_run(loop);
```